**Zoom Meeting SDK Web errors 10000 and 13208**

Error 10000, SDK_VERSION_UNSUPPORTED, says that the version of the Zoom Meeting SDK for Web in use is no longer supported; the fix is upgrading to the latest SDK version. Error 13208, UNABLE_JOIN_ENDED_SIMULIVE, says that a simulive webinar has ended, and an ended simulive cannot be joined. The Zoom plugin in Anthropic's knowledge-work-plugins repository files the first under SDK version errors (10000+) and the second under simulive errors (13000+).